**Q: A reviewer objected to how my patch to the Anthropic PHP SDK decodes JSON into arrays before re-encoding it. What goes wrong there?**

Empty objects get lost. When `json_decode()` is called with `associative` true and the result is encoded again, an empty JSON object comes back as `[]`, which is an empty array.

REVIEW.md in anthropics/anthropic-sdk-php therefore lists this as an Important issue whenever the JSON is encoded again, whether as a request body or as a response body the SDK passes on. The fix it gives is to decode to `stdClass` instead. The rule is tied to the round trip: it concerns JSON that is decoded and then encoded again.